To override your saved screen-reader preference for just one Claude Code session, you have two options that outrank the settings file. The order, from weakest to strongest, is:

1. the `axScreenReader` setting
2. the `CLAUDE_AX_SCREEN_READER` environment variable
3. the `--ax-screen-reader` flag

When the environment variable and the setting are both present, the variable decides for that session. When the flag is passed too, it wins over the variable as well as the setting.